A graduate student who writes analysis code for her lab reads that Claude can now coordinate several coding sessions toward one goal. She pays for Claude Pro, looks for the feature on launch day, and does not find it. Why not?

When Anthropic launched redesigned Claude projects on September 17, 2026, the beta in Claude Code went only to select Claude Pro and Max subscribers who met two conditions: they used cloud sessions in Claude Code, and they had no existing projects on the web or desktop. A project she had already created for her thesis notes would have put her outside that first group. Even subscribers meeting both conditions were not all included, since access was limited to select accounts. Pro or Max subscribers without access could join a waitlist.